**We run Claude on Microsoft Foundry, the Azure-hosted kind. I saw Foundry supports Resumable Messages, so I can use it with Claude Fable 5.2 or Claude Opus 5.6, yes?**

Neither is listed for Microsoft Foundry (hosted on Azure). You may be thinking of Microsoft Foundry (hosted on Anthropic), whose list does include both.

For the Azure-hosted offering, Resumable Messages, which continue a paused assistant turn in a later request using a resumption token, are in beta on the Messages API for seven models: Claude Opus 5.5, Claude Opus 5, Claude Opus 4.8, Claude Sonnet 5.6, Claude Sonnet 5.5, Claude Sonnet 5, and Claude Haiku 5.5. That list has no Claude Fable model, no Claude Mythos model, and no Claude Opus 5.6.